# Skill scanning on Claude Enterprise: admin reference

**What it is.** Skill scanning is a feature of the Claude Enterprise plan. While it is on, Claude checks every third-party skill and plugin that users upload or edit for malicious content, and the check happens before the item can run.

**Who can't use it.** Scanning isn't available to organizations using any of these:

- customer-managed encryption keys (CMEK)
- zero data retention (ZDR)
- HIPAA configurations

**Default state.** An Enterprise organization that has never set the option has scanning on by default, where it is available. An organization that already switched it on or off keeps that choice, so an earlier decision to disable it still stands.

**Turning it on.**

1. Open Organization settings > Plugins & skills.
2. Select the "Policy" tab.
3. Turn on **Skill and plugin security scanning**.

**Custom roles.** Organizations with custom roles can define more precisely who scanning applies to. A role capability with the same name, **Skill and plugin security scanning**, can be turned on for the roles that should have access to skill scanning.

**Outcomes for users.**

| Scan result | What the user experiences |
| --- | --- |
| Passes | The skill or plugin installs normally. |
| May carry risk | It stays usable behind a caution banner that the user acknowledges. |
| Malicious content | It is blocked and can't be used. |

Only the third result stops the item. A caution banner is a warning the user has to acknowledge, after which the skill or plugin remains usable.